**Checking the Gradle setup of a Kotlin MCP client**

To confirm that a new project for the Kotlin client in the Model Context Protocol (MCP) tutorial "Build an MCP client" is configured correctly, run a build once `build.gradle.kts` has been replaced with the tutorial's contents. Those contents name the main class with `mainClass.set("MainKt")` and apply `kotlin("jvm") version "2.3.20"`, `id("com.gradleup.shadow") version "8.3.9"` and the `application` plugin. The command that performs the check is:

```bash
./gradlew build
```